# Support thread: a settings edit before a console trial

**Context:** self-hosted Claude Managed Agents on the Docker Compose development stack.

**Mateo:** I want to see my session in the console, and I also need to change a server setting. What order should I follow?

**Ines:** Check your data first. The console needs single sign-on, so you will restart with the release's mock sign-in provider, which issues an administrator's token to whoever reaches it. On Docker Desktop the sandbox containers can reach it. Under some Docker Engine releases before 28.3.3, machines on your network can too.

**Mateo:** Everything on this machine is throwaway.

**Ines:** Then confirm that port 8080 is free, and run these in the terminal you keep for `docker compose`:

```bash
export COMPOSE_FILE=docker-compose.yml:docker-compose.oidc.yml
docker compose up --build -d
```

**Mateo:** It's up. I'm opening `compose.config.yaml` in a new terminal.

**Ines:** Two corrections. In this stack, the file to edit is `compose.config.oidc.yaml`. Also, your `export` holds only in the terminal where you typed it, so repeat it in the new one before any `docker compose` command. Then apply the edit:

```bash
export COMPOSE_FILE=docker-compose.yml:docker-compose.oidc.yml
docker compose restart cma-server
```

**Mateo:** Done, and I signed in at `http://127.0.0.1:8400/`. Where is the session?

**Ines:** Select **Sessions** in the sidebar, then select yours. The page updates while the agent works, and you can send it a message there.

**Mateo:** Can I only view sessions that I started from the CLI?

**Ines:** No. You can create agents and start sessions in the console as well.